**When a teammate asks @Claude something in a Slack channel, is the result just for them?**

No. Claude Tag, Anthropic's product for using Claude in Slack, works as a shared resource in the channel. Anthropic says Claude surfaces what matters to the whole channel, not just to the person who asked. Everyone in the channel sees the work, and anyone can build on it. If one colleague asks @Claude to organize a chaotic chat into action items, for example, the others in the channel can see those items and build on them.